Using AWS SSO with Bedrock in Claude Desktop on 3P (third-party) involves a start URL, a region, an account ID and a role name. The role name maps to `inferenceBedrockSsoRoleName` and the account ID to `inferenceBedrockSsoAccountId`. The start URL belongs in `inferenceBedrockSsoStartUrl`. The SSO region has its own key, `inferenceBedrockSsoRegion`, which is separate from `inferenceBedrockRegion`, the key labeled "AWS region". Admin Console deployments work with all four SSO settings.